**Finding `structuredContent` or resource links from an MCP tool in the TypeScript Agent SDK**

Some results from `mcp__<server>__<tool>` calls include more than a string or a list of content blocks: they also come with `structuredContent` or with resource links. The `McpOutput` type describes the string or block array. For a result that has those extras, the TypeScript Agent SDK nests the `McpOutput` value under a member named `content`, and the object that holds it is `tool_use_result`.